A campsite-booking assistant on the Claude API has 1,800 test cases. Its developer tried pasting them into one giant prompt and asking which were flawed.

Anthropic's eval health checklist offers a per-case LLM auditor for sets beyond a few hundred items. Each case gets its own isolated model call with a tight audit prompt, returns a structured verdict, and the verdicts are aggregated. Auditing N cases costs roughly N cheap-model calls, so get approval first.

The suggested prompt takes `{prompt}`, `{gold}` and `{grader_description}`; adapt those field names to the eval's schema. It asks about flags such as `ambiguous` and `gold_suspect` and ends:

```
Return JSON: {"case_id": "...", "flags": {"ambiguous": {"flagged": bool, "reason": "..."}, ...}, "overall": "ok" | "review" | "broken"}
```

For the campsite set that means about 1,800 calls, after which the results are clustered by flag type and the top issues surfaced with example case IDs.